`system_actor` is the actor that the Compliance API Activity Feed shows for plugin versions stored by a Git synchronization in a Claude Enterprise organization. Synchronization differs from uploads in two further ways. A plugin that it creates emits only `claude_plugin_version_created`, with no `claude_plugin_created` event. A plugin that it removes emits no per-plugin event at all.